A real-estate agency's bot announces new listings in Zoom Team Chat, and the agents want a photo of each property with a caption and a link to the full listing page.

The media component `attachments` shows an image with an optional link, according to the message card reference in the partner-built Zoom plugin from Anthropic's knowledge-work-plugins repository. It involves two separate URLs: `img_url` points to the image, and `resource_url` is the link target. The caption goes in an `information` object containing `title` and `description`. Each of those is itself an object with a `text` field rather than a bare string. The agency's developer swaps in the property photo and listing page:

```javascript
{
  "type": "attachments",
  "img_url": "https://example.com/image.jpg",
  "resource_url": "https://example.com/full-page",
  "information": {
    "title": { "text": "Image Title" },
    "description": { "text": "Click to view" }
  }
}
```